**policy-monitor's warning about unkeepable commitments**

Among its drafting standards, the `policy-monitor` skill in the `ai-governance-legal` plugin (anthropics/claude-for-legal) tells Claude not to draft AI policy commitments that the team can't keep. The skill illustrates the problem with the sentence "we always have a human review AI outputs". According to the skill, that promise is broken the moment one automated workflow ships. The warning applies to the suggested language the skill writes to close gaps between policy and practice.